**Q: I want to log something like "so-and-so joined" along with the meeting title, but I'm a bit lost in the Zoom webhook body. Where do the name and title sit?**

In the webhook example from the Zoom plugin's guide "Retrieve Meeting Details and Subscribe to Events", the request body has two fields that the handler pulls out: `event`, the event name, and `payload`, the data. Zoom calls the meeting title its topic, and it is found at `payload.object.topic`. For a participant who joins or leaves, the name is at `payload.object.participant.user_name`.

```javascript
const { event, payload } = req.body;

// on meeting.started
console.log(`✅ Meeting started: ${payload.object.topic}`);

// on meeting.participant_joined
console.log(`👋 ${payload.object.participant.user_name} joined`);
```